Seventy-two hours for GDPR is the example given of a notification deadline that Claude should point out when briefing a legal team on a possible data breach. The figure illustrates a broader instruction, which is to flag whichever notification deadlines apply if the incident may involve a breach. It appears among the notes for incident briefs in the `/brief` skill of the legal plugin in Anthropic's knowledge-work-plugins repository.